**Claude's context window and long agent tasks**

Claude's context window is the size limit that each request from an AI agent has to stay under. An agent sends Claude a new request each time Claude uses a tool, and that request contains every earlier tool call and tool result. Each request is therefore bigger than the one before it. A long task, such as finding out why more payments are failing in an online store, takes many tool calls. The agent can finish such a task only if every request along the way remains smaller than the context window.